**Code review: request logger for a preserved-thinking migration**

*Context: the application calls the Claude API with Claude Fable 5.1, a model whose `thinking` block signatures are bound to the earlier conversation. The pull request adds a logger so that history edits can be found by diffing and replaying requests. It serializes the app's internal message list, masks user text, stores all request headers, and commits sample output.*

**Serializing the internal message list.** Please move this to the HTTP layer, for example a logging transport or an SDK hook. Internal objects show the conversation before it is re-serialized, and re-serialization changes are among the things the preserved-thinking check catches.

**Masking user text.** This has to go. The check compares bytes, so a redacted capture breaks the measurement. The files need to hold the conversation exactly as end users had it, which is why the storage comment below matters.

**Storing all headers.** Keep `anthropic-beta` and drop the rest; `x-api-key` and `Authorization` must never be written. The replay script `drop_block_probe.py` uses only the body and the beta header, and it warns about captured credentials.

**The MCP token.** Our bodies include an MCP server's `authorization_token`. The probe sends it as our harness did, because the connector's tools belong to what the check compares. Record with a test-scoped token, then rotate it when the capture work is over.

**Committed samples.** Remove them. Captures live outside the repository or in a path that version control ignores, and an eval set built from them is not committed either. Run the scripts on a machine that is allowed to hold this data, and delete the files afterwards.